Contract Reasoning, the `skills/contracts` skill in Anthropic's experimental Claude for Healthcare plugin, delivers both its plan and its final answer in chat. It composes the answer from verified findings, and facts in it are backed by quotes that were substring-verified against the contract document when they were inserted into the database. The skill's Security notes describe one narrow exception. `judged` citations, used for non-contiguous evidence such as table cells, are model-attested with a recorded audit reference rather than substring-verified, and `citations.kind` records which type a citation is.